**load-context.sh example script**

The script load-context.sh is the example that accompanies the Context Loading pattern, a SessionStart command hook, in the hook patterns reference of Anthropic's plugin-dev plugin for Claude Code. It first changes to `$CLAUDE_PROJECT_DIR` and exits with status 1 if that fails. If package.json exists, it appends `export PROJECT_TYPE=nodejs` to `"$CLAUDE_ENV_FILE"`. Otherwise, if Cargo.toml exists, it appends `export PROJECT_TYPE=rust`.

```bash
#!/bin/bash
cd "$CLAUDE_PROJECT_DIR" || exit 1

# Detect project type
if [ -f "package.json" ]; then
  echo "📦 Node.js project detected"
  echo "export PROJECT_TYPE=nodejs" >> "$CLAUDE_ENV_FILE"
elif [ -f "Cargo.toml" ]; then
  echo "🦀 Rust project detected"
  echo "export PROJECT_TYPE=rust" >> "$CLAUDE_ENV_FILE"
fi
```